A professional protocol file ready for stakeholder review comes out of Step 5, Generate Protocol, but three writing steps precede it. Assessments, statistics and operations (sections 9-12) come from Step 4, Protocol Operations; intervention details (sections 7-8) from Step 3, Protocol Intervention; and foundation, design and population (sections 1-6) from Step 2, Protocol Foundation. Earlier still, Steps 0 and 1 collect device or drug information and research similar protocols. The whole sequence is Full Protocol Mode in the clinical-trial-protocol-skill of Anthropic's Life Sciences Marketplace for Claude Code.